A repeated defect can show up on the same part, on a different part number as a process problem, at one machine or setup, or in one supplier's material. Four searches match these cases: by part number, by defect across all parts, by process, operation or cell, and by supplier or material lot, the last being the signal routed into Chain 5 of the plugin. Anthropic's Claude for Manufacturing plugin defines them in its `ncr-writeup` skill, which applies them to earlier nonconformance reports (NCRs) and closed CAPAs (corrective and preventive actions) held in the plant's quality document library.